Stopping a cron-scheduled agent in the Claude Managed Agents beta can be temporary or permanent, and the two cases use different endpoints. If the schedule might be needed again, pause the deployment, since a pause can be reversed. If the deployment is being retired for good, so that its schedule ends and it can no longer be modified, call `POST /v1/deployments/{deployment_id}/archive`, the terminal ArchiveDeployment operation.